# Runbook: Finding and Removing Idle Credentials in a Claude Tag Bundle

Use this procedure when a Bundle has collected credentials that may no longer be needed. It relies on the Claude Tag API, a beta for Claude Enterprise organizations only. The paths below follow `https://api.anthropic.com/v1/organizations/claude_tag/bundles/{bundle_id}`.

1. **Collect the full list.** Call `GET /credentials` and read every page, since the result is paginated.

2. **Identify each entry by what the response shows.** You get `display_name`, `allowed_hosts`, `path_prefixes` and `auth`, along with `id` (prefixed `apc_`), `bundle_id`, `type` (always `bundle_credential`) and `read_only`, which is `true` for a read-only credential. Secret fields are missing from `auth`, so entries can't be compared by token, password or key.

3. **Sort by activity.** `last_used_at`, `created_at` and `updated_at` are RFC 3339 timestamps. A `null` in `last_used_at` (`None` in Python) is what a credential shows before its first use.

4. **Allow for lag.** The `last_used_at` value can trail the most recent use. A credential that looks quiet may have been used later than the timestamp says. Compare `created_at` as well, because a credential added an hour ago may simply not have been needed yet.

5. **Re-read each candidate.** Fetch it alone with `GET /credentials/{credential_id}` just before acting.

6. **Record the settings.** Note the visible fields, and remember that the response can't give you the secret if you later want to add the credential again.

7. **Update or delete.** `POST /credentials/{credential_id}` changes the credential and returns it. `DELETE /credentials/{credential_id}` removes it, and the `bundle_credential_id` in the reply lets you log which ID was deleted.